**Q: We keep building internal tools that nobody notices, so I'm curious: how did people at Ramp find out about Inspect and start using it?**

Mostly by watching colleagues use it in Slack, according to Ramp Staff Software Engineer Austin Ray. Inspect, Ramp's internal background agent, is accessed via the web, but many people kick off sessions from Slack. In the middle of a conversation, someone mentions @Inspect and asks it to handle something, put up a PR (pull request) with a fix, or investigate.

Ray told Boris Cherny in Anthropic's Office Hours interview that this ended up being the main way adoption spread. A person would hop into someone else's thread and tag @Inspect to help, and the colleague would see it and react with, in Ray's words, "oh, you can just do that? Great."